Why would one user be unable to approve any sign-in request from an app while others succeed? In the beta for signing in with Claude, certain people can't give approval at all. One example is an employee at `example.com` who is a member of Claude Enterprise organizations and nothing else, where one of those organizations has verified `example.com` as an email domain. Exclusive Claude Enterprise membership combined with a verified email domain is enough to prevent approval.